**Why an inference profile ID fails on one Amazon Bedrock endpoint**

An inference profile ID like `us.anthropic.claude-sonnet-4-6` can produce a `400` in Claude Code that names the ID, even though it is a format used with Amazon Bedrock. This happens on an endpoint that doesn't share the standard Amazon Bedrock catalog and maintains a distinct set of models. That endpoint is Mantle, which Claude Code identifies in `/status` as `Amazon Bedrock (Mantle)`. Inference profile IDs are not usable there.